Claude Haiku 5.5 thinks unless told otherwise, and those tokens come out of `max_tokens`, so the limit must leave room for them. Lowering the effort level reduces thinking. At `high` effort or below, thinking can also be turned off, as in this Python call:

```python
import anthropic

client = anthropic.Anthropic()

response = client.messages.create(
    model="claude-haiku-5-5",
    max_tokens=4096,
    messages=[{"role": "user", "content": "Is this review positive or negative: 'Fast shipping'"}],
    thinking={"type": "disabled"},
    output_config={"effort": "low"},
)
```

The trade-off is that effort can then no longer vary from turn to turn.